`input_tokens`, `cache_read_input_tokens`, and `cache_creation_input_tokens` are the three fields in a Claude API response's `usage` across which the input count is split when prompt caching is in use. Every one of the three counts toward the context window, the text a Claude model can reference while responding. Input that was read from the cache or written to it therefore occupies window space just as the rest of the input does.

```
input counted toward the context window =
    input_tokens
  + cache_read_input_tokens
  + cache_creation_input_tokens
```